**Resuming a Go message thread keeps picking up a param from the call that stopped. I set the field in thread.Params to its zero value and tried option.WithHeader, and neither helped. Why?**

Neither of those counts as a replacement. A resume on an Anthropic Go SDK message thread (beta) reuses the params of the call that stopped, and you have to replace each param separately in one of two ways: pass it to the call that resumes, or give it a different value in `thread.Params` or in a tool runner's `Params`.

Assigning the value those fields already hold, even the zero value, does not replace anything, and `option.WithHeader` doesn't either. Keep in mind that a resume must leave most request fields the same, including model, user profile, workspace and MCP servers.